An agent may still reach its MCP server for a short while after being shut out of Keycloak. In a realm that serves a self-hosted Claude Managed Agents deployment, a token that Keycloak handed out earlier can go on working for another 5 minutes, and that window applies unless the MCP server introspects the token on each use. The step that shuts the agent out is user disabling: the Keycloak administrator gets the names from the deployment's operator and disables every user on that list.